Some teams skip the SDK tool runner (beta) for the Claude API because they believe it forces Zod on TypeScript code or Pydantic on Python code. That is a misconception. Neither library is required, and outside those two languages the SDKs rely on plain structs, maps or classes. A team that prefers hand-written JSON Schema can keep it and still let the runner call the API, execute tools and feed results back to Claude. The helpers that take the raw schema are `betaTool()` for TypeScript and `@beta_tool` for Python.